**`response.container` in programmatic tool calling**

`response.container` describes the code execution container in a Claude API response that uses programmatic tool calling (PTC), the beta that lets Claude's code call tools. In the Claude Cookbook's Python example of November 24, 2025, it has an ID in `response.container.id` (prefix `container_`) and an expiry time in `response.container.expires_at`. A stateful, multi-turn workflow sends the ID back on later requests, which single-turn workflows do not need to do. If the container expires, the workflow must be restarted.

```python
response = client.beta.messages.create(
    **request_params,
    betas=["advanced-tool-use-2025-11-20"],
    extra_body={"container": container_id} if container_id else None,
)
if hasattr(response, "container") and response.container:
    container_id = response.container.id
```